After creating storage for a Claude-based wedding-planning assistant, a venue chain's administrator opens three AWS screens to copy the bucket name, region and key by hand into an asset register. The Enterprise Frontier Safeguards (EFS) CloudFormation stack for a customer-held Amazon S3 bucket reports these values itself, as stack outputs:

| Output | What it holds |
|---|---|
| `BucketName` | The bucket |
| `BucketRegion` | The region of the bucket and key |
| `KeyArn` | The KMS key that encrypts the bucket |
| `TemplateVersion` | The version of the file, `"2"` |

A single region value is enough, because `BucketRegion` describes the bucket and the key together. These outputs should come from a stack built with the file in the **Connect storage** dialog box, the only file the customer runs. The template printed in Anthropic's documentation exists for review and is not meant to be deployed.